# Exit code 2 in Claude Code hooks and how it interacts with JSON

A hook in Claude Code is a user-defined handler that runs automatically at a point in the session, such as before a tool call. A hook signals "stop this" by exiting with code 2. On events that can block, Claude Code then halts the action: a `PreToolUse` hook prevents the tool call, and a `UserPromptSubmit` hook rejects the prompt. The explanation attached to the block is whatever the hook wrote to stderr. If the hook also printed JSON that makes a blocking decision, the reason inside that decision replaces stderr.

A hook may print JSON on stdout and exit 2 in the same run. The result depends on what the JSON is.

| JSON printed alongside exit 2 | Outcome |
| :- | :- |
| Sets `continue: false` | On events such as `Stop` and `SubagentStop`, the field wins over the exit code, and Claude or the subagent ends its turn. On `PreToolUse`, the call is blocked whether or not the field is present. |
| Other JSON that passes schema validation | Claude Code reads the output fields, but a `permissionDecision` of `"allow"` cannot let the action through. On `Elicitation` and `ElicitationResult`, `hookSpecificOutput` is ignored. |
| Fails schema validation | The block holds. Stderr becomes the reason, and the validation failure is recorded in the debug log. |

The first row matters most to authors of `Stop` and `SubagentStop` hooks. When the goal is to keep Claude or a subagent working, the hook must omit `continue: false`, because including it ends the turn.